"I have the manual on disk, but how do I get it into the request?" A developer at an appliance repair firm wants Claude to answer technicians' questions from a PDF and show the supporting pages. The Claude API's citations feature does this, and it takes PDF content as base64-encoded data inside a document block, the content entry that carries a file. Preparing the data in Python has three parts: open the file in binary mode with `"rb"`, encode the bytes with `base64.b64encode`, and call `.decode()` to turn the result into a string.

```python
import base64

pdf_path = "manuals/dishwasher.pdf"
with open(pdf_path, "rb") as f:
    pdf_data = base64.b64encode(f.read()).decode()

source = {"type": "base64", "media_type": "application/pdf", "data": pdf_data}
```

That dictionary becomes the document block's `"source"` value. He adds a `"title"` and `"citations": {"enabled": True}` to the same block. Citations work on all current Claude models.